Raising effort, the Claude Platform's cost-for-intelligence setting, widened the gap between uncached and metered cost on Anthropic's 478-problem SWE-bench Pro subset. Charging all input tokens at the input price would multiply Claude Opus 5.5's cost by 2.4 at `low`, by 3.8 at `high`, and by 5.4 at `xhigh`, where only one run was made. Claude Sonnet 5.5 moved the same way, from 2.4 at `medium` to 3.1 at `high`, with cache reads at $0.10 USD per million tokens. These multiples measure the payoff from prompt caching, which bills repeated context as cache reads.